The TypeScript error `TypeError: Cannot read properties of undefined (reading 'messages')`, when it comes from Claude prompt caching code, typically follows an SDK upgrade or the use of an outdated example. Such code calls the feature through `beta.promptCaching`, but prompt caching is available on `client.messages` with no beta prefix. Cutting that part out of the call path is the fix.

```typescript
// Instead of:
client.beta.promptCaching.messages.create(/* ... */);

// Use:
client.messages.create(/* ... */);
```